**`credential_id` in credential error details**

`credential_id` is a string field found in two error details objects of the Claude API's Beta reference, in addition to their `error_code`. It holds a credential identifier, which starts with `apc_`.

```
BetaCredentialAlreadyExistsErrorDetails object
  credential_id: string
  error_code: "credential_already_exists"

BetaCredentialHostInUseErrorDetails object
  credential_id: string
  error_code: "credential_host_in_use"
```

Both objects therefore have two fields: the identifier and the fixed code that names the error.